**The `values` array in MCP completion results**

`values` is the array of suggestions inside the `completion` object that a Model Context Protocol (MCP) server returns for a `completion/complete` request. The server ranks the entries by relevance. Under the 2026-07-28 specification, one response can hold a maximum of 100 items in this array. The optional `total` and `hasMore` fields beside it can report how many matches exist and whether more results are available.